**Worked example: scoring a seven-incident replay in the oncall-kit**

Suppose a team is running Phase 3 (Validate) of the oncall-setup skill from Anthropic's oncall-kit repository, which tests draft triage playbooks before they go live. The numbers here are hypothetical, and the rules are the skill's.

*Selection.* The skill calls for 5–10 resolved incidents left out of Phase 1 mining, or the most recent ones if history is thin, a fallback Claude must disclose. Claude holds out seven, spread across the failure classes. The team has no page-severity incidents to include, so the results file has to say that the paging dimension is untested.

*Grading.* A separate session or subagent that didn't write the diagnoses grades them under `eval/replay.md`. It is prompted skeptically, and a human confirms.

| Grade | Meaning | Count |
|---|---|---|
| ✅ | correct | 4 |
| ⚠️ | partially correct | 1 |
| ❌ | wrong | 2 |
| 🚫 | harmful (would have misdirected mitigation or paged wrongly) | 0 |

*Write-up.* Claude writes `eval/replay-results.md` with the grade table and per-incident links. Both ❌ results get a proposed diff showing the playbook change that would have prevented the miss.

*Gate.* A pass needs ≥70% ✅ plus ⚠️ and zero 🚫. Five of seven is about 71%, so this replay passes. Had the ⚠️ been a ❌, four of seven would be about 57% and the replay would fail. A single 🚫 would fail it at any percentage.

That swing of about 14 points from one grade is why the skill presents the figure as a smoke test, not statistics. The substance of the gate is the review of each wrong or harmful result and its diff. The real quantitative gate is the later shadow period, where evidence accumulates.